**Freeing context without abandoning a task in Claude Code**

Partway through a long job in Claude Code, the context window may be filling up while the earlier discussion still matters. Wiping the history would lose it, so the better move is to shrink the conversation into a brief summary that keeps the essentials. Claude Code does this on its own near the limit through auto-compaction, which is why users rarely run into a hard wall. To trigger it yourself, run:

```
/compact
```